**Per-call `connection_id` for multiple accounts**

`connection_id` identifies one connected account of an app in Zapier, and `list_zapier_connections` is the call that finds it. When an owner has multiple accounts for the same app, such as two Slack workspaces or a personal and a work Gmail, the build-connector skill in Anthropic's small-business plugin doesn't fight over which one is the default. It passes the specific `connection_id` on each `execute_zapier_read_action` or `execute_zapier_write_action` call instead.